Tomás posts a weekly summary of new automation accounts and the level of access each one started with. His script accepts only two role names, and he wonders whether that is safe.

He reads `platform_service_account_created` activities from the Claude API's compliance activity feed (`GET /v1/compliance/activities`). Each records that a service account was created and includes `organization_role`, the organization role the account was created with. The value is typically "admin" or "developer", but the field is a plain string: a role the service does not recognize is recorded verbatim. His script should therefore print any other value as it arrives instead of rejecting it.

```json
{
  "type": "platform_service_account_created",
  "service_account_id": "svac_...",
  "organization_role": "developer"
}
```